To check a change, a user can have Claude take a screenshot of a running iOS or Android cloud device, and Claude can also start and stop those live devices. One condition applies: launching a device draws on the organization's device time, so according to the marketplace listing Claude does it only at the user's request. These device controls come from the Revyl plugin.